**Directory deactivation and the tenant administrator list**

A directory deactivation does not take anyone off the tenant administrator list in Claude for Government. When an administrator leaves, removing them is a separate step, done on the Admins page of the tenant admin portal. Until a tenant administrator removes them there, the departed person's name remains on the list.